**I always thought Anthropic's AI for Science Program was biology-only. I'm a physicist, so is there any point applying?**

Yes, physics is one of the fields the AI for Science Program supports. The list covers biology and life sciences, chemistry, medicine and healthcare, environmental science, physics, computer science, earth sciences, and other fields with potential for significant scientific impact. Your impression has some basis, because life sciences are the particular focus. Anthropic is especially interested in projects where Claude can help researchers understand complex biological systems, speed up drug discovery, analyze genetic data, or serve other life sciences uses. That emphasis doesn't exclude a physics project from applying for the free API credits.